An incident timeline at a wedding-planning platform doesn't add up. Cloud logs show that the team's storage bucket was misconfigured on Monday afternoon, but Anthropic's warning is stamped Tuesday morning, and the author of the timeline suspects a delivery bug.

The gap is normal for customer-owned storage events, part of organization webhooks on the Claude API (beta, header `webhooks-2026-10-07`). Anthropic checks a bucket once a day, and only that check starts `external_storage.failed` and `external_storage.recovered`. Either event can therefore come a day or more after the bucket really changed.

Measured from the check, the delays are short. `external_storage.failed` usually arrives about 15 minutes after the check that fails. `external_storage.recovered` usually arrives within minutes of the next daily check that passes. The event's `created_at` marks Anthropic's first attempt to send it, so it dates neither the breakage nor the check.